**A missing or disabled extension**

If the Claude in Chrome extension was never installed, or someone turned it off, Claude Code cannot find it for browser automation. Opening `chrome://extensions` in the browser and installing or enabling the extension fixes this. The sign of the problem inside Claude Code is the `/chrome` menu, where the extension is shown as "Not detected".